A hands-free cooking speaker passes Claude's answer to a speech engine as it streams in. The first prototype forwards every payload it receives, so the voice reads out braces and field names. The developer needs to pick out only the words meant for the cook.

In a streamed Claude Messages API response, those words travel in `content_block_delta` events. A delta is one incremental piece of a content block, and text pieces have the delta type `text_delta`:

```json
{
  "type": "content_block_delta",
  "index": 0,
  "delta": { "type": "text_delta", "text": "Hello frien" }
}
```

The speaker should check both `type` fields and read the `text` string inside `delta`. The inner check matters because tool input and thinking also arrive in `content_block_delta` events, under other delta types. As `"Hello frien"` shows, a piece can end in the middle of a word, so the app buffers whole words before speaking them.